Three regional teams at a hotel chain reach Claude through different clouds, and the lead developer wants to give all of them the same housekeeping-schedule agent. Before writing code, he checks where it can run and how mature the feature is.

Claude Managed Agents sessions, each an agent instance within an environment, are offered on four platforms, all in beta:

- Claude API
- Amazon Bedrock
- Claude Platform on AWS
- Claude Models on Google Cloud (Anthropic managed)

The beta header is `managed-agents-2026-04-01`.

One platform needs extra care. On Amazon Bedrock, most of the standard session code samples need changes, and some sections of the session documentation don't apply. The team using Bedrock should read the Claude Managed Agents for Amazon Bedrock guide first and should not copy another team's session code unchanged. Amazon Bedrock and Claude Platform on AWS are listed as separate platforms, so each AWS team should confirm which one it uses.